Someone upgrading to Claude Code 2.1.299 may find that an MCP server called `a__b` or `a_` has lost the permission it used to get from the rule `mcp__a`. That release stopped one allow rule from covering servers with similar names. Each server now needs a rule carrying its whole normalized name, in the pattern `mcp__<server>__*`. Agent definitions follow the same logic: an entry under `tools:` brings in tools from the named server and no other, and a server with a double underscore in its name goes in the list as:

```
mcp__<whole name>__*
```